# Review comments on a team's Claude Cowork onboarding draft

The draft is for a Claude Team plan whose members see **Chat** and **Cowork** as separate options. Each quoted line is followed by a correction.

> "Everyone can choose any approval mode."

An approval mode sets when Claude asks before acting, and on Team and Enterprise plans an admin decides which ones members get. **Automatically approve** is present unless it's off for the organization, while **Skip all approvals** stays hidden until an admin allows it. With neither available, members see no picker.

> "Auto means Claude never interrupts you."

That describes **Skip all approvals**, which can put data at risk. In **Automatically approve** (**Auto** on the picker), Claude runs by itself but stops to ask if anything looks unsafe.

> "Approval modes don't touch connectors."

Both **Automatically approve** and **Skip all approvals** apply to connectors. Tell members to set tool permissions, which determine what Claude can use in each connector. Add that tools marked **Needs approval** run without asking under **Skip all approvals**.

> "Paste your preferences at the start of every session."

Standing instructions remove that chore for preferences, conventions, and background. They can be set account-wide as Global instructions, or per folder through a `CLAUDE.md` file. Suggested replacement text: "Open **Settings > Cowork** (claude.ai/settings/cowork), click **Edit** next to **Global instructions**, type your instructions, and click **Save**. They apply to all your Cowork sessions."